**How to add BM25 keyword search to a RAG pipeline in Python**

This procedure follows the Claude Academy course "Claude with Amazon Bedrock". It assumes a retrieval-augmented generation (RAG) pipeline that already has a document split into `chunks` and a vector store for semantic search, which matches on meaning by using embeddings. BM25 (Best Match 25) adds lexical search, which matches exact keywords.

**1. Create the store** with the course's `BM25Index` class.

```python
store = BM25Index()
```

**2. Add every chunk**, each wrapped in a dictionary under the key `"content"`.

```python
for chunk in chunks:
    store.add_document({"content": chunk})
```

**3. Query the store.**

```python
results = store.search("What happened with INC-2023-Q4-011?", 3)
```

The two methods should look familiar. `BM25Index` keeps an API similar to that of the course's vector store, with `add_document()` and `search()`, and that consistency makes the two systems easy to use together.

**4. Inspect the ranking.** BM25 places text that contains the exact search term ahead of text that is related in meaning but lacks the term. For the incident ID "INC-2023-Q4-011" in the course's example document, the results were Software Engineering and Cybersecurity, the parts that discuss the incident. The unrelated Financial Analysis part was not surfaced in their place.

**5. Move to hybrid search.** Once both systems work independently, send the user's question through semantic search and lexical search in parallel, then merge the two sets of results for better overall relevance.